Strung onto the end of a provisioning script for a bike-repair booking bot are three cleanup steps: one reformats the Claude API reply, one pulls out a field, and one deletes quote marks. The Anthropic CLI, `ant`, has a global flag for each job on a successful response. `--format` chooses the output format. `--transform` applies a GJSON path, an expression that selects fields from JSON. `-r`, long form `--raw-output`, prints the transformed result without quotes when it is a string, following jq semantics.

The script only needs the new agent's ID, a single scalar value, and the pairing for that is `--transform` plus `-r`:

```sh
AGENT_ID=$(ant beta:agents create --name "Bike Repair Bot" \
  --model '{id: claude-sonnet-5-6}' --transform id -r)
```

Agents are a beta resource, which is why the command starts with `beta:`.